**A score history that means the same thing in every row**

If one round of tuning a Claude-powered app scored 40 cases and the next scored only the 12 that had been failing, the two numbers would measure different things. Eval hill-climbing, the cycle of editing the app and re-scoring it on a fixed eval, avoids this by never leaving cases out. After a single change lands in the real codebase files, every case is evaluated at the chosen number of repetitions. This stage of `/claude-api hillclimb` is called Run.